Cutting back a benefit in an employee handbook may take more than editing the text: advance notice or consideration may be needed, and in some cases the cut cannot apply retroactively. The risk arises because handbook policies are treated as contractual in some states, so taking away what an earlier version promised carries legal weight there. This warning comes from the promise check step of `handbook-updates`, a skill in Anthropic's employment-legal plugin.